A travel app answers questions about ferry schedules with Claude Sonnet 5 and a search tool. To keep replies quick, the developer switched off the model's reasoning step with this request field:

```text
thinking: {type: "disabled"}
```

Since then, the assistant often answers from memory and leaves the search tool untouched.

The two things are connected. When thinking is disabled, Claude Sonnet 5 becomes less inclined to call tools or to consider searching. An application that depends on tool calls while thinking is off should put an explicit nudge in the system prompt. For the ferry assistant, the developer might write:

```text
Ferry schedules change. Use the search tool to look up the current schedule before answering any question about departure times.
```

Thinking stays disabled, and the system prompt now supplies the push toward the tool.